Choir members send a repertoire planner two sorts of documents: plain-text lyric sheets and PDF concert programs. Its Go developer has an open reader for each and wonders where to state a document's name and format when uploading it for Claude.

The helper `anthropic.File()` in the Claude API Go SDK carries that information. Files API uploads use multipart encoding, and the helper attaches the filename and content type for it. Its three arguments are the reader, the filename and the content type:

```go
anthropic.File(f, "upload_me.txt", "text/plain")
anthropic.File(report, "report.pdf", "application/pdf")
```

Lyric sheets follow the first form and programs follow the second, each with its own filename. The result goes in the `File` field of `anthropic.FileUploadParams`, which is passed to `client.Files.Upload`. That call runs without a beta header on SDK 1.65.0 or later.